Henrik is designing a monitoring panel for a manufacturing plant's automation team. Each thread in a Claude Managed Agents session gets a colored badge showing its state, and he needs to know how many badges to draw so that no state goes unlabeled.

Four badges cover it. The Claude API's beta type for a session thread's status, `BetaManagedAgentsSessionThreadStatus`, takes one of four string values:

```
BetaManagedAgentsSessionThreadStatus = "running" or "idle" or "rescheduling" or "terminated"
```

Henrik maps one badge to each of `"running"`, `"idle"`, `"rescheduling"` and `"terminated"`, matching the lowercase spelling exactly in his code. His first sketch had only three badges and left out `"rescheduling"`, so he adds it before handing the design to the team.